# How to Install the Zoom Plugin and Prepare Its MCP Servers

These steps apply to the Zoom plugin for Claude, found at `partner-built/zoom-plugin` in the anthropics/knowledge-work-plugins repository on GitHub.

**1. Install the directory.** Add the plugin's directory as a local Claude plugin. The manifest sits at `.claude-plugin/plugin.json`. A second file, `.mcp.json`, defines the bundled Zoom MCP connectors.

**2. Decide whether to use the connectors.** The plugin works standalone from its bundled skills, so the MCP servers are an addition. The README says the plugin "gets supercharged when Claude can use the bundled Zoom MCP servers" from `.mcp.json`. Read `CONNECTORS.md` for a description of the connectors.

**3. Export bearer tokens first.** Before using the bundled MCP servers, set a token for each Zoom surface that Claude should use:

```bash
export ZOOM_MCP_ACCESS_TOKEN="your_zoom_user_oauth_access_token"
export ZOOM_DOCS_MCP_ACCESS_TOKEN="your_zoom_docs_mcp_access_token"
export ZOOM_WHITEBOARD_MCP_ACCESS_TOKEN="your_zoom_user_oauth_access_token"
```

Two kinds of token appear here. The first and third variables hold a Zoom user OAuth access token, and the Docs variable holds a Zoom Docs MCP access token.

**4. Design the MCP flow.** The slash workflow `/setup-zoom-mcp` decides when Zoom MCP fits and sets up a safe Claude workflow. Describe the goal after the command, as in the README's example:

```text
/setup-zoom-mcp I want Claude to search meetings, pull recording resources, and create follow-up docs
```